An operations analyst has a long report, a photo of a whiteboard from a planning meeting and an afternoon to turn them into a presentation. His usual method is to retype the key points into blank slides.

Claude can build the deck as an artifact, work that opens in a panel beside the conversation, starting right in the chat. It draws on what he provides: the conversation itself, attached files like meeting notes, a report or a photo of a whiteboard, his skills, and connected tools such as his drive, calendar or team chat.

He attaches the report and writes, "Make a six-slide Claude Slides deck from this report for my leadership team." For material that lives in a connected tool, he names the tool: "Pull this quarter's numbers from [the tool] into a one-page update for my team, as a Claude Doc."